**We collect OpenTelemetry data from Claude Code across many machines, but I can't see which host sent what. Shouldn't the hostname be there already?**

It isn't included unless you opt in. Claude Code 2.1.326 (November 16, 2026) added `OTEL_RESOURCE_INCLUDE_HOST`, which includes two values in the OpenTelemetry resource attributes: `host.name` and `host.id`. The option is off by default, so updating Claude Code alone does not add them. Turn `OTEL_RESOURCE_INCLUDE_HOST` on for the installations that you want to tell apart, then look for `host.name` and `host.id` among the resource attributes. Each machine needs version 2.1.326 or later, which `claude --version` confirms.